`contact_center:delete:recording:admin` is the OAuth scope (permission string) that the granular scopes reference in the partner-built Zoom plugin for Claude lists for deleting Zoom Contact Center recordings. It covers all four recording delete endpoints: Delete a recording, Delete engagement recordings, Delete queue recordings and Delete a user's recordings. The reference, kept in Anthropic's knowledge-work-plugins repository, gives no separate delete scope for any one of them.